# Review Notes on a Draft Extension for the MCP Progressive Disclosure Working Group

This illustrative review covers a draft submitted to the repository of the Progressive Disclosure Working Group (WG), a Model Context Protocol (MCP) group concerned with organizing primitives (Tools, Resources, Prompts, Tasks). The draft groups tools by their annotations, ships only a Python implementation, has no demonstration, and says that all clients must adopt it.

**Comment 1, fit.** The draft is in scope as a proof of concept, and the shared repository exists for reference implementations and experimental findings. Adding use cases and constraints would serve requirements gathering, and adding test results would serve pattern exploration, the other two in-scope activities.

**Comment 2, languages.** Experimental extensions SHOULD support at least Python and TypeScript. Please add the TypeScript implementation.

**Comment 3, missing material.** Extensions SHOULD include end-to-end working demonstrations along with detailed instructions that let others integrate. The draft has neither yet.

**Comment 4, wording.** Remove the statement that all clients must adopt the design. The WG may document a pattern, but requiring particular client or server behavior is outside its power. If the design depends on a change to the protocol, the WG cannot approve that either, and any recommendation has to go through the SEP process.

**Comment 5, neighbors.** Because the design relies on annotations, it touches the Tool Annotations IG, whose annotation-based filtering and selection intersects with how primitives are organized and surfaced. The Skills Over MCP WG, which maintains the published Skills extension, is also related, as skill discovery and progressive disclosure overlap with grouping.